**Our billing admin key is handy, and Claude never gets handed the secret anyway. Any reason not to put it in the Claude Tag Bundle for our support channel?**

There is a strong one. A Claude Tag Bundle holds credentials that Claude uses to call outside services from Slack, and anyone who can work with Claude where that Bundle is attached can have Claude use them. Keeping the secret's text away from Claude doesn't reduce what the secret is able to do at the billing service.

Give the secret only the access that Claude needs. If the job is looking up invoices, supply a key limited to that. Credentials can be added with the Claude Tag API, a beta available only to Claude Enterprise organizations.